**Letting Claude Cowork work directly with your systems**

Claude Cowork becomes more capable when it can work inside a user's own systems. An example is querying ad-platform data from a BigQuery warehouse instead of pulling exports. The user decides on permissions and access. The feature that provides this link between Cowork and outside tools is called a connector, and the place to add one is the Connectors page, reached through Customize → Connectors.